While writing test fixtures, a QA engineer at a car rental firm needs to mimic the calls Anthropic makes to the company's Claude approval service. He is unsure which headers are always there and why early captures show no signature.

Those calls are Inference hooks requests (Claude Enterprise organizations only), which ask your AI security server for an allow or deny verdict. Three headers are fixed on every one:

```
Content-Type: application/json
User-Agent: anthropic-dlp/1
Accept-Encoding: identity
```

Any custom request headers that the administrator configured are sent alongside them, so his fixtures should include those too. The `webhook-*` signature headers are conditional: they appear once the organization has a signing secret. Captures taken before a secret existed will lack them, which explains what he saw. A server must verify signatures before it enforces.